**Q: A while ago I signed in to the Claude `ant` command-line tool a second time and called that login `other-ws`. I've completely forgotten how I set it up. My everyday one is `default`. How can I look at the other one?**

What you created is a named profile, which is how the `ant` CLI stores a sign-in together with its organization and workspace. To inspect one by name, give that name to `ant profile get` through the `--profile` flag:

```bash
ant profile get --profile other-ws
```

The flag matters in your case. Any `ant` command that doesn't name a profile uses the active profile, and the active profile is `default` until you make another one active. If you aren't sure of the spelling, `ant profile list` lists your profiles.